Diego maintains a chat application that acts as a Model Context Protocol (MCP) client. A server author asks whether the app can get output from a language model for the server, and how the server would know.

The answer in MCP 2026-07-28 is the `sampling` field of `ClientCapabilities`, the object describing what a client may support. The field is present if the client supports sampling from an LLM. The smallest declaration, minimum baseline support, looks like this:

```json
{
  "sampling": {}
}
```

Two optional sub-fields extend it: `context` for context inclusion through `includeContext`, and `tools` for tool use through `tools` and `toolChoice`. Diego should weigh one caveat before building on it. `sampling` is deprecated as of protocol version 2026-07-28 (SEP-2577), although it remains in the specification for at least twelve months.